**Context management and memory tools in the Python SDK**

Context management features entered the Anthropic Python SDK in version 0.69.0 on 2025-09-29, the release that also added Claude Sonnet 4.5. Version 0.72.0, dated 2025-10-28, extended context management with the ability to clear thinking. Support for filesystem memory tools came later, in version 0.86.0 on 2026-03-18. Clearing thinking was not part of the original 0.69.0 addition and needed the October release.